**Q: I want a "Connect to Zoom" button in my app, but I've never done this sort of login before. Could you walk me through what happens from the click onward?**

That button starts Zoom's User OAuth 2.0 flow, which lets an application act on behalf of an individual user. The Zoom plugin's Authentication Guide, in Anthropic's `knowledge-work-plugins` repository, breaks it into seven steps:

1. The user clicks "Connect to Zoom".
2. Your app redirects the user to the Zoom authorization URL.
3. The user grants permission.
4. Zoom redirects to your callback with a code.
5. Your app exchanges the code for an access token.
6. Your app uses the access token for API calls.
7. Your app refreshes the token when it has expired.